Priyanka has just inherited an operations role at a publishing house. Her predecessor left a spreadsheet of the domain entries in the company's Claude setup, and she suspects it has drifted from what is really configured. She wants to ask the system directly.

The beta `list` method in the Anthropic TypeScript SDK returns the domains of a Claude Tag bundle, a bundle being an organization-level Claude Tag resource that has domains nested under it. She needs the bundle's ID as the first argument:

```ts
const page = await client.beta.organization.claudeTag.bundles.domains.list(
  bundleID,
  { ...params },
);
```

The name `client` refers to the SDK client, and `params` stands for the request parameters. The SDK sends GET /v1/organizations/claude_tag/bundles/{bundle_id}/domains and returns a `BetaClaudeTagBundleDomainsPageCursor`. The path names one bundle, so Priyanka calls `list` once for each bundle that her spreadsheet covers.